An application that wants to see a tool call's input while it is being written, without waiting for the finished input, can stream it from the Claude API. The cost is extra handling in the client, which must cope with JSON that is incomplete or not valid. This capability is named fine-grained tool streaming.